### `content` in a custom tool result is a list

`content` on a Claude Managed Agents `user.custom_tool_result` event holds a list of content blocks. Text produced by a custom tool therefore becomes a dictionary with `"type": "text"` and a `"text"` value, placed inside square brackets. The finished event is itself an item of another list, the `events` argument of the Python method `client.beta.sessions.events.send`.

```python
client.beta.sessions.events.send(
    session_id=session.id,
    events=[
        {
            "type": "user.custom_tool_result",
            "custom_tool_use_id": "sevt_abc123",
            "content": [{"type": "text", "text": "All 42 tests passed."}],
        }
    ],
)
```